The `ant` CLI admin profile is used during setup of Enterprise Frontier Safeguards (EFS, in beta) on Claude Models on Google Cloud (Google managed), when a platform saves its buckets and keys through the Admin API. It isn't the credential for onboarding end customers. Ahead of the first end customer, the platform leaves the admin profile and unsets `ANTHROPIC_AUTH_TOKEN`, the variable that held the admin access token. It then signs in with the CLI to its default workspace, or picks another credential meant for onboarding calls.